Which content can't go to an EFS workspace under any circumstances? The answer is protected health information. On Claude Platform, a company that onboards customers to Enterprise Frontier Safeguards (EFS) picks a workspace for every Claude API request it sends. Whenever the chosen workspace has EFS turned on, the request must not contain protected health information, whichever customer's user profile ID it carries.